**Q: Okay, I've picked between Zoom's Team Chat API and Chatbot API. Is the setup path the same from here either way?**

It differs. The API Selection Guide in the partner-built Zoom plugin's team-chat skill lists three next steps for each choice. For the Team Chat API, which sends messages as an authenticated user, start with Environment Setup to get credentials, move to OAuth Setup to implement the OAuth flow, and then send your first message. For the Chatbot API, which sends messages as a bot, Environment Setup also comes first, but the credentials include the Bot JID. After that, Chatbot Setup covers building your first bot, and Webhook Architecture explains webhook events. Both paths share the first step and separate after it.